A finance analyst at a software company notices that the conversions X credits to its ads do not match the sign-ups recorded in the company's customer database. Her director asks which number is right. The `x-ads-attribution` skill in the X Ads - Automations.app plugin, a read-only set of X Ads skills on the Claude marketplace, addresses this by having Claude build a side-by-side ledger. The ledger covers dates, currency, event, date basis, click/view windows, models, coverage, deduplication, revenue and maturity. Claude is also told to show both sets of figures: X attributed conversions and the results observed on the site or in the CRM. With the ledger, the analyst can compare the conditions behind each count line by line.